# A conversation about `any`, schemas and JSON on Claude Opus 5.5

Two developers were planning an invoicing feature on the Claude Messages API.

**Priya:** My plan is to define `create_invoice` and `get_order_info`, then send `tool_choice` as `{"type": "any"}`. That obliges Claude to call one of the tools, lets it choose which, and forbids a reply with no call.

**Tomás:** You have the meaning right, but we run Claude Opus 5.5, which answers `any` with a 400 error. Thinking settings make no difference. Claude Opus 5.6 does the same, along with Claude Sonnet 5.6 and 5.5, Claude Fable 5.2 and 5.1, and Claude Mythos 5.2 and 5.1.

**Priya:** What do people use on those models?

**Tomás:** They leave `tool_choice` at `auto`. It works on every model, and Claude Opus 5.5 can think or explain before it calls anything. The next step depends on why you wanted to force a call.

**Priya:** Partly so the invoice arguments always fit my `input_schema`, the JSON Schema for the tool's parameters.

**Tomás:** Strict tool use covers that goal. You turn it on with `strict: true` on the tool definition.

**Priya:** The other reason is the summary screen. It needs a fixed JSON shape, and I was going to read it out of a tool call.

**Tomás:** For a response in a fixed JSON shape, use structured outputs instead.

**Priya:** And if one step really needs `create_invoice` to run?

**Tomás:** Ask for that tool by name in a `user` message. Claude Opus 5.5 might still reply without calling it, so our code checks for a `tool_use` block, which is how a call appears in the response.